**Q: Logging looks like such a small part of MCP. Was it really costly enough to deprecate?**

SEP-2577, the Model Context Protocol (MCP) proposal created on 2026-04-14, judged its value low relative to its complexity. MCP Logging allows servers to send structured log messages to clients through the protocol. Supporting that in the core specification means adding log message types, severity levels and the `logging/setLevel` request, and those additions increase the implementation surface for all clients and servers.

The feature also overlaps with existing infrastructure. SEP-2577 names stderr for stdio transports and OpenTelemetry for structured observability as standard mechanisms better suited to the job. MCP Logging is unchanged on the wire during the deprecation period, so current implementations keep working while they plan for removal.